Progressive disclosure is the technique that the `claude-api` Agent Skill uses to keep Claude's context efficient. Instead of loading all of the skill's documentation at once, Claude loads the parts that match three things. These are the project's language, the surface in use (the Messages API or the Claude Managed Agents beta), and the specific task, such as tool use, streaming or batches.